Shoppers at a lab-equipment retailer ask a support bot about glassware and solvents. When `claude-opus-5-5` refuses a question, the bot's code catches it, sends a second request to a different model, and stitches the results together. The team runs one deployment on the Claude API and another through Google Cloud, and would like to delete that code in both.

Server-side fallback fits. The API itself retries a refused request on another model and returns one response, configured through the `fallbacks` field. `claude-opus-5-5` is among the supported models.

The feature is in beta on both of its platforms, the Claude API and Claude Models on Google Cloud (Anthropic managed), and its beta header is `server-side-fallback-2026-07-01`. It adds no extra charge: each attempt is billed at the prices of the model that ran it, and `usage.iterations` in the response records every attempt.